Tool use on the Claude API can be integrated the same way as any other typed interface. The developer defines the schema, handles the callback and returns a result. One thing differs from a classical API integration: the caller on the other side is a language model, and it chooses which function to call based on the conversation.